**The anatomy of a workflow step in AI Fluency for Scientists**

In the Claude Academy course AI Fluency for Scientists (beta), a workflow step is described by three parts: its inputs, its process and its outputs. A step does one thing, and it can be checked on its own. Steps also connect, because the output of one step is exactly the input that a later step needs. For example, a clean data table produced by one step is the input to the statistics step.